Where does the document live? For Go code sending it to the Claude API, the answer picks the struct. Plain text already held in a string calls for `anthropic.PlainTextSourceParam` and its `Data` field. A PDF reachable online calls for `anthropic.URLPDFSourceParam` and its `URL` field. PDF bytes in memory are base64-encoded into the `Data` field of `anthropic.Base64PDFSourceParam`. The call around the struct stays the same in every case, because the Anthropic Go SDK's `anthropic.NewDocumentBlock` is generic.

```go
msg := anthropic.NewUserMessage(
    anthropic.NewDocumentBlock(anthropic.PlainTextSourceParam{Data: "..."}),
    anthropic.NewTextBlock("List the main points"),
)
```